A customer-managed key, once attached to a workspace, stays attached. While turning on Enterprise Frontier Safeguards (beta) on Claude Models on Google Cloud (Anthropic managed), you select the key under **Encryption key** in the Claude Console to have your data encrypted with your own key. Because attaching is permanent, read the limitations of customer-managed keys before you save the workspace or create it.